The head of research at a boutique advisory firm has two questions before her associates start using AI-drafted company profiles. Can the drafts follow the firm's own templates, and can the associates send them out without checking?

For the S&P Global Plugin, a partner-built plugin in the `anthropics/financial-services` GitHub repository, the README answers yes to the first and no to the second. It describes the skills as starting points, because every organization has unique needs, and encourages firms to adapt the prompts, outputs and workflows to their specific processes, templates and data needs. It also says the skills are provided as-is and that generated outputs and data are not guaranteed to be correct. The warning appears in bold: "Always verify outputs generated by an LLM for correctness." Her associates therefore need to check each draft.